Telling Anthropic which end customer is behind a Claude request is part of every Enterprise Frontier Safeguards (EFS) call that a platform makes on Amazon Bedrock, and the identifying value sits in one of two places. For the Messages API and for `InvokeModel`, it goes in the body of the request. For `Converse`, it is nested inside `additionalModelRequestFields`. Streaming changes nothing about either placement. The field in question is `user_profile_id`, and it must name the profile linked to the end customer's Bedrock project.